**An MCP server connects halfway through a conversation**

New tools arriving from an MCP server after several turns tempt an application to extend its `tools` list. On Claude Haiku 5.5 or another model with preserved thinking, doing so invalidates the thinking blocks already in the conversation, as would deleting a tool or rewording one. Claude Platform's prefix check treats `tools` as content that must match what came before each block. To avoid the failure, the application keeps sending the original `tools` and makes additions or removals in a system message, a `role: "system"` entry in `messages`.